Claude Opus 4.7 is addressed by three different model ID strings, depending on the platform:

- `claude-opus-4-7` on the Claude API, Microsoft Foundry, Claude Platform on AWS, Claude Models on Google Cloud (Google managed) and Claude Models on Google Cloud (Anthropic managed)
- `anthropic.claude-opus-4-7` on Amazon Bedrock
- `global.anthropic.claude-opus-4-7` on Amazon Bedrock (bedrock-runtime)

Only the two Amazon Bedrock entries carry a prefix. Claude Platform on AWS uses the unprefixed form, the same as the Claude API.